**I save each tool definition separately as JSON. To restore one in Go, I unmarshal first and then call `param.SetJSON`, same as for a full request, right?**

Not for this type. That two-step pattern suits `MessageNewParams`, but in the Anthropic Go SDK a single `ToolUnionParam` or `MessageParam` is itself a union, a value that holds one of several variants. If `UnmarshalJSON` fills in a variant, the SDK sends the variant and not the raw JSON that you attached. Skip the unmarshal and make only the one call:

```go
var tool anthropic.ToolUnionParam
param.SetJSON(b, &tool) // b is the stored tool JSON
```

A stored `MessageParam` is restored the same way. `param.SetJSON` needs SDK v1.20.0 or later.